# Timeline: one channel's first month in Claude Tag

This story follows a Slack channel through the Claude Tag API (beta, Claude Enterprise organizations only). Its workspace belongs to an Enterprise Grid, and the organization owns the workspace only through its Grid connection.

**Day 1.** The workspace isn't set up. Listing its channels returns `404`, as does filtering List Slack Workspaces by its Slack ID or looking up the channel, which isn't set up either. A Set Up Slack Channel request with no settings works anyway and also sets up the workspace with no settings. From now on the workspace behaves like any other.

**Day 5.** A person picks a reply mode in Slack. Reads may return it, but it doesn't count as a stored setting, just as a code channel's starting model wouldn't. The channel began without settings and has nothing stored, so its record can still be replaced.

**Day 9.** Someone sets the channel up again in claude.ai with read-only mode off, and the record is replaced. The saved `slch_` ID returns `404`. Because the integration keys its records by Slack's workspace and channel IDs, it looks the channel up and finds the new ID.

**Day 12.** An admin stores settings and attaches a Claude Tag Bundle. Either action rules out replacement.

**Day 30.** The team wants a fresh configuration with sessions and memory intact, so the admin resets the channel. Every setting is cleared except the reply mode, which can't be. The request returns `runner_pool_restricted`, so it is resent without the environment setting. Detaching the Bundle removes the attachment, and the channel now inherits whether Claude is on.